**"The conversation must end with a user message." What does this error mean? Same request ran fine on Sonnet 4.5.**

Your `messages` array ends with an assistant turn, a technique called prefill, where you write the start of the reply yourself. Claude Sonnet 5.6 rejects a prefilled last assistant turn with a 400:

```text
This model does not support assistant message prefill. The conversation must end with a user message.
```

Expect this breaking change when moving from Claude Sonnet 4.5, Claude Sonnet 4 or Claude Haiku 4.5. Remove the trailing assistant message so that a user message comes last, then replace the prefill according to its purpose, for example with structured outputs if it controlled the format.